**Sketch the ideal advisor timing for a multi-file refactor**

*Haiku 4.5 executor, using Anthropic's coding block. Where do the consults land?*

Orientation comes first, then a consult with the stronger advisor model, then the real work. The Haiku coding system prompt block for the Claude API's advisor tool (beta) draws the line this way:

```text
If the task requires orientation first (finding files, fetching a source, seeing what's there), do that, then call advisor. Orientation is not substantive work. Writing, editing, and declaring an answer are.
```

A refactor runs longer than a few steps, so the block asks Claude Haiku 4.5 for at least two consults: one before committing to an approach and one before declaring done. Short reactive tasks, where the tool output just read dictates the next action, need no repeated calls, since the first call adds most of the value.